To see where a modernization stands without needing a connection, users of Anthropic's code-modernization plugin can open a single page that works offline. It brings together the proof that new code matches old behavior, the rules, the map and a copyable next step. In release 1.0.0 of this Claude Code plugin, the file is named `REPORT.html`.